**Keeping a broken policy hook from letting actions through in Claude Code**

A hook that enforces a policy in Claude Code protects nothing while it is broken. On most events, a hook that crashes, points at the wrong script path, or runs out of time does not stop the action, and Claude Code goes ahead with it. To have such a failure block the action, add `"onFailure": "block"` to the hook's configuration. Three hook types accept it: `command` and `http` hooks from Claude Code v2.1.295 onward, and `mcp_tool` hooks from v2.1.328 onward.